**A friend at another company can set Claude API keys to never expire, but I don't see that option, and my custom dates are capped. Is my Console broken?**

Nothing is broken. That behavior is what you get when your organization has a maximum expiration policy for API keys. With such a policy in place, the Claude Console restricts both the presets and custom dates to the organization's maximum, and it removes **Never** from the choices.

Without that policy, the options for a Developer API key are presets of 3 hours, 1 day, 7 days, or 30 days, a custom date and time, or **Never**. Since expiration can't be changed after creation, plan to replace your key before its date arrives.